**Logging server tool calls in Go**

*Anthropic Go SDK. I want to log which server-side tool ran and the input it got. Which fields?*

Match `anthropic.ServerToolUseBlock` while iterating the response content. That block represents a call to a tool the Claude API executes on the server, such as code execution. The tool's name is in `b.Name`, and `b.JSON.Input.Raw()` returns the input as a raw JSON string, ready to print:

```go
for _, block := range response.Content {
    switch b := block.AsAny().(type) {
    case anthropic.ServerToolUseBlock:
        fmt.Println("tool:", b.Name, "input:", b.JSON.Input.Raw())
    }
}
```

For code execution, the output of the run is read from a separate result block, either `anthropic.BashCodeExecutionToolResultBlock` or `anthropic.CodeExecutionToolResultBlock`.